**Shell form for Claude Code command hooks**

Shell form is how a Claude Code command hook runs when its handler has no `args` list. The `command` string is handed to a shell: `sh -c` on macOS and Linux, Git Bash on Windows, or PowerShell when Git Bash isn't installed. That shell tokenizes the string, expands variables, and interprets pipes, `&&`, redirects, and globs. Shell form is the one to choose when the hook depends on shell features such as pipes or `&&`.